Fifteen minutes of validity and a poll every five seconds are the timing values in the Zoom plugin's sample device-code response, written as `expires_in: 900` and `interval: 5`, both in seconds. That sample also points the user to `https://zoom.us/activate` through `verification_uri`, and includes a `device_code` for the device to poll with and a `user_code` for the user to enter. All five fields come back from Zoom's `/oauth/devicecode` endpoint in the Device Authorization Flow, as shown in the plugin's OAuth flows guide in anthropics/knowledge-work-plugins.